A senior associate finds the bracketed tags in her drafts distracting. She asks the assistant to turn them off, and to stop showing a confidence level on trademark clearance results.

She is running `/ip-legal:customize` in the ip-legal plugin from Anthropic's claude-for-legal repository, and her request meets a guardrail. The skill tells Claude to flag guardrail degradation, meaning a change that would weaken the plugin's safeguards. It calls three markers load-bearing and says not to remove them: the `[review]` flag, source attribution tags, and `[verify]` tags on cited authorities. It also calls clearance confidence load-bearing on `/clearance` output and says not to suppress it.

This fits how the plugin describes itself: every output is a draft for attorney review, and citations are tagged by source so that a lawyer knows which came from a research tool and which need checking.